One to three items is the limit for a formative math check, and each of those items must stay within a focus that the teacher agreed to beforehand. Whenever a student response is routed as prior-grade versus on-grade, that routing has to rest on the coherence map. These three conditions appear in the cross-cutting checklist that Claude works to under k12-check-for-understanding, one of the four skills in Anthropic's k12-teacher-skills GitHub repository.